A product owner sees that every main screen of an agent-built tracker works and asks what remains before it counts as complete. In the Canopy build plan from Anthropic's archived riv2025-long-horizon-coding-agent-demo repository, the remainder is Phase 4, Integration + Polish, steps 42 through 49. It adds user preferences and theme switching, export/import functionality, and keyboard shortcuts throughout the app. Animations and polish come next, followed by completion of the dark theme and performance optimization. Step 48 runs end-to-end (E2E) tests against the running frontend and API together. Step 49 is final testing and bug fixes. Several of these steps match the plan's success criteria, which require restorable exports, app-wide shortcuts and a fully polished dark theme.